**Q: A colleague told me Anthropic is switching off the Claude Code advisor because it thinks the models have improved enough that a second model is rarely needed. Is that the actual reason given?**

Yes, that matches what Anthropic said. In its changelog entry of December 21, 2026, Anthropic explained the decision this way: "Models have become much more capable since we introduced the advisor, so most tasks no longer need a second model's input." The advisor is an experimental Claude Code feature that provides that second model's input. Anthropic's claim concerns most tasks, not all of them, and the entry also described how to get a second opinion from a stronger model by asking Claude to use a subagent with that model. The shutoff starts January 5, 2027 for use through Anthropic's own API and apps, except Claude Enterprise in AWS Marketplace.